`file_content.write_to_file("output.txt")` is the second of two calls that put a Claude Files API file on local disk with the Anthropic Python SDK. The first, `client.files.download`, takes the file ID and returns the object that carries the `write_to_file` method.

```python
file_content = client.files.download("file_011CNha8iCJcU1wXNR6q4V8w")
file_content.write_to_file("output.txt")
```

The ID must belong to a file that the code execution tool or skills created, because user uploads cannot be downloaded. `client.files` needs SDK 0.124.0 or later and no beta header, and the Files API is not on Amazon Bedrock or Google Vertex AI.